**Who ended the share, and whose share was it?**

A help desk lead, Sofia, gets a ticket: a team's Claude artifact stopped pulling data through Ben's connector, and Ben says he changed nothing.

The Compliance API feed (`GET /v1/compliance/activities`) can explain this through `claude_artifact_connector_share_revoked`. It records that a member's share of a connector (MCP server) on an artifact was revoked, so the artifact no longer runs that connector's calls with the member's access.

Two fields name different parties. `shared_by_user_id` is the member whose share it was, here Ben. `actor` is whoever revoked it, or the system when the sharing member was found to have view access only. Sofia matches `claude_artifact_id` and `mcp_server_id` to the artifact and connector in the ticket, then reads `actor`. Some shares stop working without producing this record.